Someone using claude.ai who wants to limit how and when their personal data is shared or used through cookies can open the overflow menu and click "Settings > Help > Your privacy choices." A visitor on Anthropic's main website, anthropic.com, scrolls to the footer and clicks "Terms and policies > Privacy choices" instead. The browser offers another route: turning on global privacy controls. Refusal is not available for necessary cookies, the category covering authentication, site preferences and security.